A pest-control company's advice app shows customers a generic "try again later" screen whenever Claude declines a question. The developer's `except` block never fires in these cases, and he would like a second chance at an answer before giving up.

A declined request on the Claude Messages API is a successful response, not a 4xx or 5xx error, which explains the silent exception handler. It arrives with `stop_reason` set to `refusal`, and the app should read `stop_details` on that response. The request can then be retried on a fallback model, meaning a different model that receives the refused request. There are two places to do it: server-side, or in the developer's own client, where his code checks for `refusal` and resends the request to the other model. If the request enables Resumable Messages (beta), that feature's steps for `refusal` apply instead.